**Tool Reference: Salesflare Connector for Claude**

The Salesflare connector gives Claude tools, or named operations, for working with data in Salesflare, a CRM (customer relationship management system). Their names fall into create, update, list and get groups.

Four tools create records, and each has a matching tool that updates the same kind of record:

| Record type | Create tool | Update tool |
|---|---|---|
| Account | `create_account` | `update_account` |
| Contact | `create_contact` | `update_contact` |
| Opportunity | `create_opportunity` | `update_opportunity` |
| Task | `create_task` | `update_task` |

Seven tools list data:

- `list_accounts`
- `list_contacts`
- `list_opportunities`
- `list_pipelines`
- `list_tags`
- `list_tasks`
- `list_users`

One further tool, `get_account_feed`, is the only one whose name begins with `get_`.

Comparing the groups shows a pattern. Accounts, contacts, opportunities and tasks each appear under list, create and update. Pipelines, tags and users appear only under list, with no create or update tool named for them.

Because the set includes create and update tools alongside the list tools, the connector both reads and writes CRM data. It does so according to the permissions of the connected Salesflare user, so what that user is allowed to do in Salesflare governs what the connector can read or change.